An engineer at a robotics lab is wiring a Windows control station into live video sessions. He is looking at a struct of startup settings and wants a known set of values to begin with, including log files that he can recognize later.

The Windows example for the Zoom Video SDK in the Zoom plugin, part of Anthropic's knowledge-work-plugins repository, fills `ZoomVideoSDKInitParams` (the struct passed to `initialize`) like this:

```cpp
ZoomVideoSDKInitParams params;
params.domain = L"https://zoom.us";
params.enableLog = true;
params.logFilePrefix = L"zoom_video_sdk";
params.videoRawDataMemoryMode = ZoomVideoSDKRawDataMemoryModeHeap;
params.shareRawDataMemoryMode = ZoomVideoSDKRawDataMemoryModeHeap;
params.audioRawDataMemoryMode = ZoomVideoSDKRawDataMemoryModeHeap;
```

Six fields are set. The domain is `https://zoom.us`, logging is turned on, and the log file prefix is `zoom_video_sdk`. The three raw data memory modes, for video, share and audio, all take the same value, `ZoomVideoSDKRawDataMemoryModeHeap`. Both strings are wide string literals, written with the `L` prefix.